**Q: A coworker told me upper and lower case never matter for table and column names in SQL. Is that so for Snowflake and MySQL?**

Your coworker is mistaken for both, going by the SQL dialect reference in the data-context-extractor skill from Anthropic's knowledge-work-plugins repository. In Snowflake, identifiers (the names of things such as tables and columns) are uppercase by default unless you quote them. A case-sensitive name therefore goes in double quotes:

```sql
"Column_Name"
```

MySQL's behavior depends on the operating system. Table names are case-sensitive on Linux but not on Windows, so the case of a table name matters on a Linux MySQL server.